"Why did sign-ups drop on Tuesday?" is a question whose answer often lies outside the data model, scattered over Slack threads, incident trackers, release notes and docs, according to Anthropic's data team. The team wanted its Claude Tag analytics agent in Slack to be able to find what happened around the time a metric moved: an incident, a feature flag being flipped, a competitor's announcement. As it reported in August 2026, it closed the gap by connecting the agent to a catalog of company documents, discussions and events, its internal knowledge index.